An online bike shop's developer wants a field that says whether the pipeline or a person last fixed the product-description plugin's version, so that CI can skip redundant requests.

The Claude Enterprise Plugins API has no such field. The origin of the pin still matters: after a pin set in claude.ai, an administrator's later save there might become the served version without anyone choosing it. A pipeline that must control what members get should set the served version on every run, even when that version is already served:

```
POST /v1/organizations/plugins/{plugin_id}
```

The request carries `served_version_id`. Each successful request sets the pin through the API again and cancels any wait, meaning a version held for its content scan. A pin set through the API before November 8, 2026, should be treated as set in claude.ai until it is replaced with this call.